A key created in claude.ai by the primary owner, with scopes matching the task, is what lets an IT team automate a Claude Enterprise organization. With it the team can handle members and invites and read the beta usage and cost analytics. It also reaches the endpoints specific to Enterprise: groups and their members (read and write), custom roles (read only, using the `read:members` scope), spend limits and the Claude Enterprise Analytics API. In current SDK releases, all of this sits under `client.beta.organization`.